**Claude answered the test request. Is the integration finished?**

Not yet, since a successful reply from the Claude API doesn't say which organization paid. Open the Claude Console and begin by verifying that your test customer, a second organization of yours, is linked. Next, look at the bill there. When both results are right, publish your app, which lets your customers link it. These steps close out the setup of Linked billing, currently a Claude Platform OAuth beta.